**Claude's automatic memory and Claude Cowork**

Memory, when it is turned on, lets Claude remember things from a user's conversations on its own. That same memory applies in Claude Cowork tasks when those tasks run remotely. It has a limit worth knowing: this automatic memory is not the context that reliably carries from task to task. That role belongs to what the user sets up deliberately, namely global instructions, the standing brief applied to every Cowork session, and projects, the workspaces tied to a specific stream of work.